# A Pairing Conversation: "Where Is the Memory Tool?"

Two developers are adding a memory store to a support-triage agent built on Claude Managed Agents. A memory store (public beta) is a workspace-scoped set of small text documents that outlives a single session.

**Ines:** I attached the store, but I can't find a "remember" or "recall" tool to enable.

**Tom:** There isn't one. The store appears in the session container as a directory, `/mnt/memory/<store-name>/`. The agent searches it with `grep` or `glob`, opens a file with `read`, changes it with `write` or `edit`, and can use `bash` as well. Those are the same file tools it uses everywhere else.

**Ines:** Then I need a paragraph in my prompt that gives it the path.

**Tom:** The platform adds that for you. For every mount, a short description goes into the system prompt with the name, the path, the access level and any `instructions` you set on the resource. If this session needs special guidance, say "record each resolved ticket category", put it in `instructions`. That field is optional, holds up to 4,096 characters, and supplements the store's `name` and `description`.

**Ines:** When the agent saves a file there, do I copy it out afterwards?

**Tom:** No. Writes under the mount are persisted to the store. Each one produces a memory version, an immutable `memver_...` snapshot, just as a host-side `memories.update` call from our Python SDK code would.

**Ines:** And the next session sees it?

**Tom:** One exception matters. On a self-hosted sandbox the directory is a local copy, so other sessions see a write only after the worker has synced it.

**Ines:** Could we keep the ticketing API key in there?

**Tom:** Never. Memories are returned verbatim into later sessions that mount the store. Use vault `environment_variable` credentials.